**Troubleshooting: Claude replied, but no calendar event exists**

*Symptom.* A Python program built on the Anthropic SDK defines a `create_calendar_event` tool, sends one Messages API request to `claude-opus-5-6`, and exits. Nothing shows up in the calendar and there is no confirmation to display.

*Check.* Print `response.stop_reason`. When it reads `tool_use`, Claude has decided that a tool call is needed and is waiting on the outcome. The response contains a `tool_use` content block, which is Claude's request: a tool `name`, a unique `id` and a structured `input`.

*Cause.* The program stopped halfway. A tool that you define is executed by your code, so the calendar API is only called if your program calls it. Even the smallest tool-using program, with one tool, one message, one call and one result, makes two `client.messages.create` requests.

*Fix.* Locate the call first. Text might sit ahead of it in the content array, so filter on block type and avoid a fixed position:

```python
tool_use = next(block for block in response.content if block.type == "tool_use")
print(f"Tool: {tool_use.name}")
print(f"Input: {tool_use.input}")
```

Run your calendar operation with `tool_use.input`. Then report the outcome in a second request, as a `tool_result` block placed in a message with the `user` role. Here `result` is the dict your operation returned:

```python
import json

result_message = {
    "role": "user",
    "content": [{
        "type": "tool_result",
        "tool_use_id": tool_use.id,
        "content": json.dumps(result),
    }],
}
```

The value in `tool_use_id` has to be the `id` of the call being answered. Send this message last, after the original user message and Claude's previous reply.